The `stop_details` object identifies the policy category behind a refusal in the Claude Messages API. It appears in responses whose `stop_reason` is `"refusal"`, in addition to the usual response fields. No model is excluded, since refusal responses include the object on every model. The two fields answer different questions: `stop_reason` shows that the request was refused, and `stop_details` shows which category triggered it.